Role-based access control (RBAC) is how Claude Enterprise manages access, and it has three parts. Members are the organization's people, groups are named sets of members, and roles are sets of permissions attached to a group. Access is set by role, not member by member, and a member on a custom role gets what the roles on their groups grant. Changing a role changes access for every member of that group at once.